A higher-priority directory group in Claude for Government takes over as soon as it gains configuration for a person, meaning any Config setting set or locked for it tenant-wide or in that person's organization. It replaces the lower-priority group that applied before, and that group's settings stop applying to the person, locked ones included. Three other changes can alter the applying group in the same way: removing a group's last setting, changing the priority order, and changing the person's group memberships in the identity provider.